Comic artists upload scripts to a critique site, and its "ask Claude again" link carries the stored script's ID in the URL. The server copies whatever ID arrives into the next Messages request. A tester pastes in an ID from another account and gets a critique of someone else's unpublished story.

Scripts stored with the Claude Files API are referenced by a `file_id`, and files are not scoped to an end user: any API key with access to the workspace can access them. For that reason, an application must never accept `file_id` values from end users or other untrusted sources, since a supplied ID would let one user read what another uploaded.

The fix is to treat each file ID as a server-side reference. The site's own database records which artist owns which file, and the server looks the ID up there before building the request.